An automated review flagged an issue on a pull request, and Samuel, the team's tech lead, has decided that it doesn't apply. He wants to close that item directly instead of asking the author to change working code.

Claude Approvals, which adds the **Claude Approvals** check to GitHub pull requests, has a command that can close findings by ID. Samuel posts it as a new comment, alone on the first line:

```
@claude approvals resolve f-1a2b3c4d
```

One command takes one to eight finding IDs of that form, so more than eight findings need another comment.

Write access to the repository isn't enough on its own. The command can close findings only if the `findings` list in the policy file, `.claude/approvals.yml`, names him. A 😕 reaction on his comment would mean the command wasn't carried out in full.